**Glossary for operators using the Claude for commerce merchant agent**

These terms describe the merchant agent, the agent for the people running the store in the open-source Claude for commerce blueprint.

**Analysis delegate.** An optional component that runs queries for analysis. The queries are read-only and are bounded by a time budget and a size budget.

**Approval.** The human action that lets a staged change apply. It happens outside the conversation, and its form depends on the runtime: a merchant portal button on the Messages API path, a confirmation prompt in the Agent SDK console, or an always-ask permission policy on the apply tool on Claude Managed Agents. Typing approval into the chat approves nothing.

**Campaign draft.** A marketing campaign that the agent prepares with audiences, placements, and budget.

**Daily digest.** The agent's rundown of what needs attention, including low stock, slow movers, and order exceptions.

**Guardrail.** A store limit such as maximum price move, promotion depth, restock size, campaign budget, or a protected field. Guardrails are checked twice: at staging and again at apply time.

**Listing improvement.** Better listing content or corrected catalog data, produced from material that the operator supplies.

**Margin preview.** What accompanies the agent's recommended price changes and promotions, which stay within the store's guardrails.

**Performance explanation.** The agent's account of how the business is doing: why a metric moved, which segment drove the movement, and how pace compares with a comparable period.

**Preview card.** The form in which the operator sees a staged change.

**Staged change.** Any write that the agent proposes, whether a listing update, price change, inventory action, promotion, or campaign. Each one carries an ID generated by the server.